**Q: The header value my MCP client sends looks scrambled, like `=?base64?...?=`. So proxies and logs can't read it, right?**

They can. Base64 is an encoding, not encryption, and SEP-2243 (the Model Context Protocol proposal on Streamable HTTP headers, created 2026-02-04, status Final) warns that it provides no confidentiality.

The wrapping exists so that tool parameter values with non-ASCII characters, leading or trailing whitespace, or control characters can travel safely in a `Mcp-Param-{Name}` header. A load balancer, proxy or logging system that sees the header can decode the value. Server developers therefore SHOULD NOT mark passwords, API keys, tokens or personally identifiable information with `x-mcp-header`, the schema annotation that mirrors a tool parameter into a header.